Inserting an instruction right after Claude's `tool_use` block, ahead of the matching `tool_result`, makes the Claude Messages API return a 400 error. The fix is to move it after the `user` message holding the tool results. A valid spot has a `user` turn, or an `assistant` turn ending in a server tool result, immediately before it, and either an `assistant` turn or the end of `messages` after it. All other spots fail the same way. These constraints apply to mid-conversation system messages (`"role": "system"`) that carry content: `text`, `tool_addition`, or `tool_removal` blocks.